Two invoicing products are merging under one brand, and the lead engineer proposes retiring the older product's registration with Anthropic and pointing all paying customers at a newly created one.

The older product uses Linked billing, the beta Claude API feature that lets customers pay for Claude usage through their own Claude organization. Its registration is an OAuth app in the Claude Console, and each customer who approved it has a connection to that specific app. A connection works only with the app that the customer linked, so a new app couldn't use the existing connections.

The engineer should keep Linked billing on one production app for as long as the product offers it. A separate app can still be registered for testing, but it has its own connections, test users, status, and operator service account.